The `example-skill` template in Anthropic's claude-plugins-official repository lists optional supporting files that can sit beside SKILL.md, the main definition of a Claude Code plugin skill. They are a README.md for additional documentation, `references/` for reference materials, `examples/` for example files and `scripts/` for helper scripts. The template's sample tree shows one file in each folder:

```
skills/
└── skill-name/
    ├── SKILL.md          # Main skill definition
    ├── README.md         # Additional documentation
    ├── references/       # Reference materials
    │   └── patterns.md
    ├── examples/         # Example files
    │   └── sample.md
    └── scripts/          # Helper scripts
        └── helper.sh
```